A task list built interactively for a swarm of agents is saved at `.daisy/swarm/tasks.md`. Before writing it, Claude has gathered all agents' task details, asked for the project name, and generated the list in the proper format. Afterward it shows the user the file path and launches the swarm from that generated list. These instructions come under the heading "Generate Task List File" in the launch command of the multi-agent-swarm plugin, which appears in the command-development skill of Anthropic's plugin-dev plugin for Claude Code.